**What exactly is a "streaming refusal," and whose job is the cleanup?**

A teammate used the term in a design review for our Claude chat widget. I nodded along, but honestly I have no idea what happens or what we're supposed to build.

**Answer:** Claude's safety classifiers inspect a response while it is being streamed, and they can halt it when they see a possible policy violation. The stream then ends as a refusal, possibly after your widget has rendered a few sentences. Events that the Claude API already delivered stay as they were; it has no way to pull them back. The cleanup therefore falls to your app: detect the refusal, throw away the partial text that you displayed, and put a message in its place.